**Q: I turned on sign-in in the Enterprise Admin Console, but some users don't see "Log in" in the Claude add-in. We deployed a manifest for our third-party platform a while back. Should I redeploy?**

Yes. A manifest made for a third-party platform can hide "Log in", so replace it whichever deployment route you take.

Deploy Claude for Microsoft 365 from Microsoft AppSource, either for Excel, PowerPoint, and Word or for Outlook. Outlook has an additional requirement: Microsoft Graph admin consent. When deploying from AppSource isn't possible, use the manifest file for the app in question. Excel, PowerPoint, Word, and Outlook each have one. After deployment, give members the credential for your provider, if it needs one.